**Briefing: how the prior-auth-review-skill handles its waypoint files**

Waypoint files are the JSON records in which the prior-auth-review-skill (Anthropic's anthropics/healthcare repository) saves the results of a prior authorization review. Subskill 1, the intake and assessment stage, produces `waypoints/assessment.json`, and Subskill 2, the decision and notification stage, produces `waypoints/decision.json`. Several of the skill's instructions to Claude concern these files.

*Resuming.* At startup Claude checks whether `waypoints/assessment.json` exists. A file whose status is not "assessment_complete" triggers an offer to resume. Accepting (Y) loads the assessment and moves on to Subskill 2, while declining (N) archives it and opens a new request. With no such file present, work starts at Subskill 1.

*Protection.* Overwriting a waypoint file is forbidden unless Claude has asked for confirmation or made a backup. Before proceeding, it verifies that the files have the expected structure. Related implementation requirements ask Claude to show progress during MCP queries and data analysis, and to continue with available data, noting limitations, when optional data is missing.

*Errors.* Invoking Subskill 2 without `waypoints/assessment.json` leads to a notice that Subskill 1 must be completed first. If a waypoint file cannot be written, the error gives the file path, permissions and disk space are checked, and the user is offered a retry. A separate error lists any required MCP connectors that are unavailable.

*Final checks.* The workflow is not complete until four things are verified: all required waypoint files were created, the decision has a clear rationale documented, all required fields are populated, and the output files were generated successfully.